**Q: What does `external_key_id` mean on the `anthropic_beta_workspace` data source, and where does such an ID come from?**

In the Anthropic Terraform provider, `external_key_id` is the ID of the customer-managed encryption key (CMEK) configuration used for the Workspace. When it is set, data stored for that Workspace is encrypted with the referenced key. Setting the field on a Workspace has a prerequisite: CMEK must be enabled for your organization. The key configurations themselves are created with the External Keys API. On the `anthropic_beta_workspace` data source the attribute is a read-only String, so there it reports which key configuration the Workspace uses.